A federation rule in Workload Identity Federation links matching Idira Secure Workload Access (SWA) identities to the Anthropic service account that the workload acts as when calling the Claude API. The recommended layout is one rule for each Anthropic service account. Adding a workload that needs different access calls for a new rule together with a new service account.